**How do I stop sharing a Claude artifact?**

Open the artifact, click "Share," and change the choice under Who has access. Pick "Only you" on Pro, Max, and Ultra plans, or "Only people invited" on Team and Enterprise plans.

To cut off one person you added, open their access level and select "Remove." On Pro, Max, and Ultra, people you invited by email (beta) keep access after a switch to "Only you," so remove them this way.

On Team and Enterprise plans, owners can also remove outside access to individual artifacts. Make these changes in Claude on the web or Claude Desktop, since Claude for iOS and Claude for Android can't change sharing settings.